**Making Claude Cowork apply your standards every time**

Once a task such as a competitive teardown has turned out the way you like, you can keep that approach for later runs, and it takes only a short conversation. There are two routes in Claude Cowork. Ask Claude to turn the work done so far in the task into a new skill, or ask it to edit an existing plugin skill, such as the Product Management plugin's `/competitive-brief`, with your feedback.